**I always figured a QuickBooks aging report only lists invoices that customers still owe money on. Can a cash forecast just add up every row?**

No, not according to the gotchas file of the cash-flow-snapshot skill in Anthropic's Small Business plugin. It warns that QuickBooks sometimes shows USD 0-balance invoices in its accounts receivable (AR) aging exports. Those invoices are fully paid, so the cash has already been collected. Counting them as money still to come inflates the inflow projections. The skill lists this first among its five known edge cases and labels the practice of including fully paid invoices from the aging report as the "Bad" approach.